# Rollout plan: staging, keeping and reversing a move to Claude Enterprise

This plan covers Claude Desktop computers that are changing from a cloud provider setup, called Claude (third-party), to Claude Enterprise.

**Phase 1: pilot.** Send the changed configuration to a few computers on every operating system you run. If the policy or profile sets `allowedWorkspaceFolders`, which limits the folders that the migration brings, the pilot includes an extra test: open a migrated project, open a session in it, and confirm that their files are there.

**Phase 2: everyone else.** Deploy to the remaining computers and send users their migration steps.

**Phase 3: after the move.** Two things stay in place:

* the `importThirdPartyHistoryIntoOrgUUID` key, still deployed
* the Claude (third-party) data on each computer

**Settings > Privacy > Import** can't work without either one.

**Fallback: roll everyone back.** Save a copy of the earlier configuration before phase 1, since the rollback consists of restoring it. That covers Claude Code's managed settings in addition to Claude Desktop's policy or profile. A fleet in which users could switch between the cloud provider and Claude Enterprise needs two more values in the policy or profile:

| Key | Value |
|---|---|
| `deploymentMode` | `3p` |
| `disableDeploymentModeChooser` | `true` |

From then on Claude opens with the cloud provider for every user. Weigh one limit before choosing this path: work that people did in Claude Enterprise stays in Claude Enterprise, so they won't find it in Claude (third-party).